Any server built on the Model Context Protocol (MCP), the open standard that connects tools to AI applications, can deliver interactive connectors with a rich user interface. This works within any supporting AI product and is not limited to Claude. The extension to MCP that makes it possible was announced under the title "MCP Apps - The First Official MCP Extension," and it is called MCP Apps.